One word is compulsory in one spot and inert in another when an OpenAI SDK talks to Claude. Leave it out of a `json_schema` `response_format` and the request is not accepted; add it to a function under `tools[n].function` or `functions[n]` and nothing is enforced. The word is `strict`, as handled by Anthropic's OpenAI SDK compatibility layer. A booking agent whose tool arguments must be strictly validated against their schema needs the native Claude API and its structured outputs feature.